"Requests scanned by Anthropic" is the label that a developer at a crossword-puzzle publisher puts on a new dashboard tile. The tile counts `anthropic_access` entries in the Compliance API Activity Feed, and the total looks far too small beside the clue-writing traffic that the publisher sends through the Claude Messages API.

The label is the mistake. `anthropic_access` is the activity type written by Access Transparency, the Claude Platform feature, available to eligible customers, that records Anthropic staff access to customer data. One activity is written for each manual view of the organization's retained covered content by an Anthropic employee or reviewer. Automated processing of requests never produces this type.

A correct label is "Views by Anthropic personnel", with each `anthropic_access` entry counted as one human view.